Kwame, who came to software from investment banking, wants the research agent to read lessons from earlier deals and to have the spreadsheets on target companies at hand. In the Deal Desk workshop for Claude Managed Agents, both go into the `resources` parameter when he creates a session with `client.beta.sessions.create()`. The memory store, which holds the prior-deal lessons, is added only when the Memory toggle in the "New Session" modal is on, and it is attached read-only:

```ts
{ type: "memory_store", memory_store_id: ids.memoryStore, access: "read_only" }
```

Files have no toggle; they are always mounted. He adds one entry for each ID in `ids.files`, shaped like this:

```ts
{ type: "file", file_id, mount_path: "targets/0.csv" }
```

The target CSVs in the workshop describe fictional companies.